Every morning a logistics company sends that day's delivery manifests to Anthropic, and they are useless a week later. Amara, the operations developer, keeps a spreadsheet of upload dates so she knows which ones have gone stale.

She can attach a lifetime at upload instead. The Claude API's beta Upload File method, `POST /v1/files`, takes an optional form-data parameter called `expires_in_seconds`. It counts seconds from the upload until the file expires, at which point its bytes become permanently unavailable. The value must fall between 3600 (one hour) and 7776000 (ninety days). One week is 604800 seconds:

```bash
curl https://api.anthropic.com/v1/files \
    -H 'Content-Type: multipart/form-data' \
    -H 'anthropic-version: 2026-10-21' \
    -H "Authorization: Bearer $ANTHROPIC_API_KEY" \
    -F 'file=@/path/to/file' \
    -F 'expires_in_seconds=604800'
```

Because the loss is permanent, Amara keeps her own copy of any manifest she might need after it expires.